A connection can drop halfway through a stream, and with eager input streaming a tool input can turn out to be JSON that does not parse. In the Claude TypeScript SDK, either event throws out of the `for await` loop over `client.beta.messages.toolRunner` (beta), and the remedy is to send the turn again. These errors are not instances of `Anthropic.APIError`, so the catch block can test for that class and rethrow real API errors.

```typescript
// catch block of a retry loop; attempt counts consecutive failures
if (err instanceof Anthropic.APIError || attempt >= 2) throw err;
console.error("tool input unparseable or connection dropped, re-issuing the turn");
runner = client.beta.messages.toolRunner({ ...runner.params });
```